**Decision guide: an agent that reads outside text and must also act (Claude Managed Agents, beta)**

Text written by people outside your team can tell an agent to use the tools it holds. Three designs are recommended when an agent has to read such text and still take action.

| Design | How it works |
| --- | --- |
| Split reading from acting | In one multiagent session, a lead agent assigns tasks to a fetcher that reads the web and a writer that changes files or records |
| One narrow custom tool | Your application runs the tool, checks its input and holds the credential |
| A person's approval | The powerful tool uses `always_ask`, so a person approves each call |

**Does the agent read tickets, emails or uploads while holding `bash` and a credential?** Replace `bash` with a single-purpose custom tool. A support agent can use an entry of `"type": "custom"` named `lookup_order`, with a `description` and an `input_schema`. The order API key lives in your application, which validates each call, such as checking that the ticket's sender owns the order, and limits what the tool touches. With those checks and read-only behavior, the tool can remain on `always_allow`.

**Is `bash` unavoidable?** Keep it and approve every call through `always_ask`.

**Does the agent read webpages or search results and also write files or change records?** Disable the web tools, or confine them to sites that you run or trust.

**Does every powerful tool need `always_ask`?** No. For the ticket-reading support agent, `write` and `web_fetch` can run on `auto`, where the server allows, denies or pauses each call, provided `allowed_domains` limits `web_fetch` to the help center. A ticket can then lead only to sandbox file changes or help center page fetches through those tools.